**I'm new to the TRES Finance plugin in Claude Code. Can I just ask in plain English whether my balances are right, and have the validation skill pick it up?**

Yes, that is how the `tres-asset-balance-validation` skill is meant to be triggered. Its instructions say to use it when a user asks to validate, verify, cross-check or audit TRES balances against on-chain data or DeBank, asks whether their balances are correct, or wants to see discrepancies. Example phrases in the skill include "Validate my balances", "Check my wallets against DeBank", "Are my TRES balances correct?" and "Show me any discrepancies between TRES and on-chain data". Whichever wording you use, the skill supports only EVM-compatible wallets.